**`Notification` or `MessageDisplay`: which Claude Code hook do I want for desktop alerts?**

Both sound like "something appeared on screen" to me.

**Answer:** Pick `Notification` for alerts. The two hook events have different triggers. `Notification` fires when Claude Code sends a notification, which makes it the event for being alerted that Claude is waiting for your input. `MessageDisplay` fires while assistant message text is being displayed, so it follows Claude's written replies.

On macOS, this entry in `~/.claude/settings.json` raises a desktop alert:

```json
{
  "hooks": {
    "Notification": [
      {
        "matcher": "",
        "hooks": [
          {
            "type": "command",
            "command": "osascript -e 'display notification \"Claude Code needs your attention\" with title \"Claude Code\"'"
          }
        ]
      }
    ]
  }
}
```